Share is an option for Claude plugins on Team and Enterprise plans. Selecting it gives a plugin, meaning a group of files that teaches Claude a particular job, to specific people. It sits alongside the other sharing methods: distributing a `.plugin` file, hosting on GitHub, or having an admin provision the plugin across the organization. Plugins are never passed to teammates automatically, so Share is one of the deliberate ways to do it.